`tunnel-setup` and `tunnel-ca` both stay out of the Argo CD Application manifests for a Claude Enterprise MCP tunnel, each for its own reason. The first holds the setup token, and the stack's setup component runs before Argo CD applies the manifests. The second applies to the **Your own CA** option and holds your certificate authority (CA) files; excluding it means that an Argo CD prune can't remove it.